**Claude for Word picks up the Claude for Excel conversation**

Claude for Word receives the conversation that took place in Claude for Excel. When an analyst finishes a credit spread in Excel and opens the memo template in Claude for Word, Claude already knows which ratios moved and which exceptions the analyst decided to surface. A short instruction is enough to begin: "draft the credit summary and the exceptions section." Both add-ins need to be installed, and the memo step comes after signing off on the spread.